**Code review: plugin sources in a GitHub-synced Claude marketplace**

The pull request adds five plugins to `marketplace.json`, where each plugin's source is declared, in the private repository `acme-corp/claude-plugins` on github.com. That repository syncs to our Claude organization marketplace (a Team and Enterprise plan feature).

**1. Relative path: approved.**

```json
"source": "./plugins/my-plugin"
```

A path to a folder inside the marketplace repository is fully supported and is the simplest option.

**2. `npm` source: blocked.** It may be valid for Claude Code, but GitHub-synced organization marketplaces accept a narrower set of types. Relative paths, `github`, `url` and `git-subdir` work. `npm`, `archive` and `command` do not.

**3. Private github.com repository owned by `acme-corp`: approved.** It shares the marketplace repository's owner, so the sync fetches it through the Claude GitHub App. One caution applies to other setups: where the owner is a personal GitHub account and the marketplace was added on or after December 10, 2026, the source must also be in the marketplace repository itself.

**4. `git-subdir` source in a private gitlab.com project: blocked.** A private `url` or `git-subdir` source qualifies when it sits on the same GitLab host as the marketplace repository and, on gitlab.com, under the same top-level group or user namespace. Our marketplace repository is on GitHub, so this source would be fetched without credentials.

**5. Public bitbucket.org repository: approved.** Credential-free fetches work for public repositories on github.com, gitlab.com and bitbucket.org. Any other host is rejected, apart from private sources on the organization's GitHub Enterprise host with its GitHub Enterprise App installed, and the same-GitLab-host case above.

**Requested change:** copy the folders for items 2 and 4 into this repository, using a git subtree or a CI step that vendors the files, and switch each `source` to a relative path.